**Sonnet or Haiku when speed matters?**

*Need quick responses from the Claude API. Sonnet vs. Haiku, and what are the IDs?*

The choice depends on what you need besides speed. Claude Sonnet 5.6 is the model for tasks that call for both speed and intelligence, and you request it with the ID `claude-sonnet-5-6`. Claude Haiku 5.5 is the model for fast, cost-effective tasks, and its ID is `claude-haiku-5-5`.

When keeping cost down is the second goal, set `model` to `claude-haiku-5-5`. When the task has to be quick and also demands intelligence, set it to `claude-sonnet-5-6`. The version numbers differ between the two families: Sonnet is at 5.6, while Haiku is at 5.5.